`max_tokens`, `messages`, `stream`, `system`, `thinking` and `tools` are the body fields shared by the Claude Messages API examples for Microsoft Foundry and Google Cloud (Google managed), both for `claude-opus-5-5`. `stream` is `false`, `system` is an array of text blocks and `thinking` has the type `adaptive`. Foundry adds `model`, while Google managed adds `anthropic_version`.

```json
{
  "max_tokens": 1024,
  "messages": [{"content": "Hello, world", "role": "user"}],
  "stream": false,
  "system": [{"text": "Today's date is 2024-06-01.", "type": "text"}],
  "thinking": {"type": "adaptive"},
  "tools": [
    {
      "input_schema": {
        "type": "object",
        "properties": {
          "location": {"description": "The city and state, e.g. San Francisco, CA", "type": "string"}
        },
        "required": ["location"]
      },
      "name": "name"
    }
  ]
}
```